**Q: The model pair is valid, yet I'm told the advisor request can still be rejected. What else gets checked?**

Data retention, if the advisor is a Covered Model. Covered Models, such as Claude Opus 5.6, require 30-day data retention unless your organization qualifies to use them with zero data retention. In Claude's beta advisor tool, that requirement applies to the model giving advice as well.

Take Claude Haiku 4.5 as the executor (the model doing the task) with Claude Opus 5.6 as the advisor. The pairing is accepted, but the request fails when your organization or workspace doesn't meet Opus 5.6's retention requirement. If you can't meet it, use Claude Opus 5.5 instead: it isn't a Covered Model, and it advises the same executors.